Deloitte's 2026 State of AI in the Life Sciences and Healthcare Industry report looked at how ready healthcare and life sciences companies felt for agentic AI. On risk and governance, it found that just 28 percent of those companies felt ready to handle what agentic AI brings. That figure is lower than the 34 percent that felt highly prepared to adopt agentic AI in the same report.